`ClaudeLanguageModel` takes more than a model and a credential. As the entry point of Claude for Foundation Models, the beta Swift package that serves Claude to Apple's Foundation Models framework, its initializer accepts `name` and `auth` plus `baseURL`, `timeout` and `serverTools`. A call that omits `baseURL`, such as the one below with `auth` as your credential value, uses the default `https://api.anthropic.com`:

```swift
ClaudeLanguageModel(name: .sonnet5, auth: auth)
```